A hobbyist runs a recipe server for Claude.ai and publishes no discovery documents at all. His login routes sit under the same subfolder as the server itself, and he wants to know where Claude.ai will look as a last resort.

It looks at the origin, not the subfolder. A draft deprecation announcement in the anthropics/claude-ai-mcp repository (effective January 8, 2026) says that when an MCP (Model Context Protocol) server has no Protected Resource Metadata (PRM) and root-based discovery also fails, the client falls back to default endpoint conventions, linking to the 2025-03-26 MCP authorization specification. These are relative to the server's origin. For the example server `https://mcp.example.com/v1/mcp` they are:

```
Authorization: https://mcp.example.com/authorize
Token:         https://mcp.example.com/token
Registration:  https://mcp.example.com/register
```

The `/v1/mcp` path appears in none of them, so routes under his subfolder do not match these defaults.